**`--desktop` (Claude Code CLI)**

`--desktop` opens the Claude Desktop app on the current directory and exits without starting a session in the terminal. It requires Claude Code v2.1.285 or later.

```bash
claude --desktop
```

With a Claude subscription, adding `--continue`, or `--resume` with a session ID, opens that session in Desktop. Beyond those, the flag takes no prompt and no other flags except `--verbose` and the `--debug` flags.